Two colleagues at an online tutoring startup want different numbers about the same Claude API traffic. Mateo, a backend engineer, wants to know how many tokens were consumed. Hana, the controller, wants dollar amounts split by service. They assumed that one report would have to serve them both.

The Claude Usage & Cost Admin API has two main endpoints, one for each question. The Messages Usage API (`usage_report/messages`) returns token-level usage data with flexible grouping, so it is the one Mateo should call. The Cost API (`cost_report`) returns financial data in USD with service breakdowns, which is what Hana needs. Both sit under `https://api.anthropic.com/v1/organizations` and require an Admin API key from the Claude Console.

One exception matters for Hana: Priority Tier costs use a different billing model and never appear in the cost endpoint, although Priority Tier usage can be tracked in the usage endpoint.